**Should I poll usage and interrupt a Managed Agents session to cap spending?**

*My plan is a loop that checks the session's cost every few seconds and sends `user.interrupt` once it passes my limit. Sound reasonable?*

Set a session budget instead. Claude Managed Agents has its own gate that runs before each model request: it checks whether consumed list cost has reached the cap and pauses the thread if so. A polling loop only learns the cost when it next checks, while the platform's check sits in front of every request.

At the cap, the session goes idle with `stop_reason: budget_reached` instead of terminating. To continue, update the budget to a value above the consumed list cost, or remove it with `"budget": null`. An accepted update resumes the paused work automatically.